**Agent SDK `total_cost_usd` doesn't match my bill. Why?**

The Claude Agent SDK works the number out on your own machine. It calculates `total_cost_usd` and `costUSD` from a price table that was bundled into the SDK at build time, except when a `modelPricing` table is in effect. The result is an estimate and not authoritative billing data.

Three situations can pull the estimate away from your real charges:

- Pricing has changed.
- The SDK version you have installed doesn't recognize the model.
- A billing rule applies that the client has no way to model.

Because of this drift, keep the fields for development insight and rough budgets, not for charging users or making financial decisions.